# How to allow fast mode for Claude Tag

Claude Tag is Claude working inside Slack. Fast mode is an option that makes a thread's output arrive faster and charges more per token for it. Organizations on the Team and Enterprise plans start with it switched off, and an Owner has to allow it before anyone can use it.

**Before you start.** Claude in Slack and Claude Code are governed by the same fast mode setting. Allowing it for one allows it for the other, so plan for both. If your organization is billed through AWS Marketplace, the toggle described below is locked.

**Steps for the Owner**

1. Open **Organization settings > Claude Code** at `claude.ai/admin-settings/claude-code`.
2. Under **Capabilities**, turn on the **Fast mode** toggle.
3. Open **Organization settings > Usage** at `claude.ai/admin-settings/usage` and turn on usage credits, which are what fast mode draws from.

**What changes in Slack.** Nothing speeds up by itself. Each session still begins at standard speed, and you can't configure a channel so that its sessions begin in fast mode, because no per-channel setting for that exists. Fast mode is turned on one thread at a time. Any member who can message Claude in a channel can do it by posting this in the thread:

```
@Claude !fast
```

**Who pays.** The organization is billed for a fast channel thread in the same way as for any other work Claude does in channels, with the fast mode rates applied.